Before a design review, a project lead asks for a line on how each candidate protein will behave in the body. One candidate is meant for imaging, another for fusion to an antibody fragment, and a colleague proposes estimating the lifetime from the amino acid sequence.

The Binder Gauntlet skill from anthropics/life-sciences tells Claude to write a PK (pharmacokinetics) note of a narrower kind. The note states the intended use, which is bare binder, Fc fusion, albumin-binder fusion, multimer or imaging tracer, and then the half-life class that the format implies. The classes given are minutes to hours for a bare binder under 30–50 kDa (renal filtration), days for albumin-binding and days to weeks for Fc. On the colleague's idea the instruction is explicit: "Do not claim a sequence-derived PK." The lead should supply each candidate's intended use so the note can name its class.